# Code review: a shell script that collects Claude Tag Bundle IDs

The script under review calls List Bundles, the beta Claude API method at `GET /v1/organizations/claude_tag/bundles`, and prints IDs with `jq`:

```bash
for n in 1 2 3; do
  curl -s "https://api.anthropic.com/v1/organizations/claude_tag/bundles?page=$n" \
      -H "Authorization: Bearer $ANTHROPIC_API_KEY" | jq -r '.data[].id'
done
```

**`page` is not a page number.** It is an optional, opaque string cursor, and its value comes from the `next_page` field of the previous response. Leave it out of the first request.

**The loop bound is a guess.** A response consists of `data`, the array of `BetaClaudeTagBundle` objects on this page (newest first), and `next_page`, which is null on the last page. That null is the stopping condition.

**The version and beta headers are missing.** Both `anthropic-version` (a string) and `anthropic-beta` (an array of AnthropicBeta values) are optional for this method. I suggest matching the documented example, which sends `2026-10-21` and `experimental-claude-tag-2026-10-21`.

**Errors are unreadable.** The method's specific error code is in the body at `error.details.error_code`, so print it. The general HTTP errors that any method can return are possible too.

Suggested revision:

```bash
cursor=""
while :; do
  body=$(curl -s -G https://api.anthropic.com/v1/organizations/claude_tag/bundles \
      ${cursor:+--data-urlencode "page=$cursor"} \
      -H 'anthropic-version: 2026-10-21' \
      -H 'anthropic-beta: experimental-claude-tag-2026-10-21' \
      -H "Authorization: Bearer $ANTHROPIC_API_KEY")
  if echo "$body" | jq -e '.error' >/dev/null; then
    echo "$body" | jq '.error.details.error_code // .error' >&2
    exit 1
  fi
  echo "$body" | jq -r '.data[].id'
  cursor=$(echo "$body" | jq -r '.next_page // empty')
  [ -z "$cursor" ] && break
done
```